**Why Claude can't interpret a picture inside a DOCX file**

Asking Claude about a diagram embedded in an uploaded DOCX file won't work, because the image can't be read or interpreted. The reason is the file type: from any uploaded document that isn't a PDF, Claude takes the text and nothing else. This text-only extraction covers non-PDF documents in general, not just DOCX.